What stops a release at one company is a passing note at another, and a lawyer who has just moved from a fintech to an ad-tech firm has noticed the difference. She wants an assistant that learns her new employer's line between a blocker and a heads-up.

The product-legal plugin in Anthropic's claude-for-legal repository addresses this in its cold-start-interview skill, which calls "P0 vs. FYI" the key question of its review-process part. A P0 is a launch blocker, while an FYI is only flagged. Claude asks for concrete cases: an example of something counsel blocked a launch over, an example of something that looked scary but where counsel said "ship it," and the thing product managers keep asking about that is almost never a problem. The skill's premise is that product counsel is company-specific, so she should answer with cases from this company.